**Q: When I set something in the admin console for Claude Desktop, will each user have to accept it before it applies?**

No. A configuration value for Claude Desktop on third-party (3P) that an administrator sets in the Enterprise Admin Console needs no approval from the user. Administrators set these values in the **Desktop 3P** section of **Organization settings** on claude.ai, by filling in fields, importing a configuration file, or using the Admin API. Users sign in with their work account, and the app downloads the settings that apply to them from `api.anthropic.com` at every launch. Whether a device uses the console's configuration at all can still depend on an MDM profile installed on it.